Marta manages a small architecture practice and works on a Windows PC. Her week is scattered across her inbox, her calendar, team chats and spreadsheets in cloud storage. She already uses Claude Code and wants it to be able to read these things on her computer.

Colibird, a plugin listed in the Claude marketplace, is made for this. According to its listing, the plugin provides skills that help Claude Code read a user's Mail, Calendar, Teams, OneDrive, files and Office documents. It works on a Mac or a Windows PC, so Marta's machine qualifies.

The reading happens through LMCP, which is Colibird's connector. The plugin has one stated requirement: the LMCP app. Marta therefore needs two pieces, the Colibird plugin, which supplies the skills for Claude Code, and the LMCP app that the plugin requires.